**Hi! Side project here, and I'm nervous about a surprise bill. Can I tell the Claude API to stop at an amount I choose?**

Yes. Go to Spend limits in the Claude Console, at `platform.claude.com/spending/spend-limits`. That page does two jobs. It shows your organization's monthly spend cap, which is the most your usage tier lets you spend on the API per calendar month, and it lets you set a spend limit of your own. Next to **Monthly spend limit**, click **Adjust limit** or **Set limit** and enter a value. The amount you pick cannot exceed your current tier's cap, so on the Start tier it can be at most $500 USD.